**The VS Code tip about terminal GPU acceleration in Claude Code**

The GPU acceleration tip is a VS Code addition from Claude Code 2.1.161, released on June 2, 2026. It addressed garbled glyphs, meaning characters that render incorrectly, and suggested two ways to fix them: disabling terminal GPU acceleration, or running Claude Code's `/terminal-setup` command.